**We bake our worker VMs from a Windows image. Will Managed Agents memory stores mount there once I add a `/mnt/memory` equivalent?**

No. On a self-hosted Claude Managed Agents environment, memory stores work only on POSIX hosts, meaning Linux or macOS, and a case-sensitive filesystem is recommended. Rebuild the image on one of those systems, then create the parent directory and hand it to the worker's user before the worker starts:

```bash
sudo mkdir -p /mnt/memory && sudo chown "$USER" /mnt/memory
```

Stop at the parent. The SDK worker (`EnvironmentWorker`, in the Python, TypeScript or Go SDK) makes each store's subdirectory itself, and it refuses the work item when something already occupies that path. Self-hosted memory stores are also unavailable on Claude Platform on AWS and Claude Models on Google Cloud (Anthropic managed).